`evaluated_permission`, when its value is `ask`, is the cue for confirming a subagent's tool call in a Claude Managed Agents (beta) multiagent session. Send `user.tool_confirmation` when that call's own event arrives on the primary stream (the session-level event stream). A confirmation sent before the call's event has arrived can return a 400 error, and answering on arrival avoids it. Java and PHP name the value `evaluatedPermission`; C# and Go name it `EvaluatedPermission`.